**Writing a year's worth of donor thank-you letters**

*We have a stack of donors to thank and one part-time staffer (me). Can Claude write individual letters, and where do I start when checking them?*

It can. In Claude Cowork, use the /donor-and-funder-relations skill from Claude for Nonprofits and share this year's gift records. Claude writes each donor's thank-you letter and includes three details about the gift: its amount, its date, and its purpose. When the letters are done, Claude lists the ones that need a closer look. Begin your review with that list, and read those letters ahead of the rest.